Claude's new memory experience and legacy memory experience can be told apart in Settings. The new experience shows Settings > Memory, or, in the updated Settings layout, a "Generate memory from chats" setting in Settings > Your Claude. The legacy experience shows Memory inside Settings > Capabilities, or, in the updated Settings layout, a setting named "Generate memory from chat history". Instructions for importing memory differ between the two, so it helps to check first.